**Logging in `onAuthenticationReturn`**

`onAuthenticationReturn(AuthResult ret)` is the callback through which the Zoom Windows Meeting SDK reports the result of authentication. The Zoom plugin's authentication guide advises making a log statement the first line of this function, so that a developer can confirm the callback fires. If the logged text never shows up, the app needs a Windows message loop, meaning code that processes Windows messages.

```cpp
void onAuthenticationReturn(AuthResult ret) override {
    std::cout << "*** CALLBACK RECEIVED ***" << std::endl;  // First line!
    // ... rest of code ...
}
```